A trusted organization's credentials bring that organization's settings with them. In Claude Managed Agents (beta), a trusted organization is another organization whose API keys and access tokens you permit in your sandboxes. When sandbox code calls the Claude API with one of those credentials, the call follows the trusted organization's data retention, encryption and region settings. The agent's tool settings, approvals and budget have no effect on it.